**I'm the admin and I don't want to drop three AI agents on my team in one go. What order does Anthropic suggest for Claude Ship?**

Anthropic recommends adding Claude Ship's agents one at a time, beginning on a single repo. Code Review, the agent that looks for bugs in pull requests, comes first. Connect a GitHub repo, set a monthly spend limit, look at the average cost per review, and then add more repos. PR Steward, which works on feedback, failing checks and merge conflicts, comes next. Start it in Manual mode, where a developer leaves a comment to start it, and turn it on by default once the team trusts it.